When a problem is too complex for one generalist system, the work can be broken into parts and handed to several specialized agents instead of having one AI model handle everything. Those agents often bring distinct expertise, and what they produce is afterward combined into one coherent response. Anthropic calls this arrangement a multi-agent architecture in its guide "Building Effective AI Agents."